**Q: We run Claude Code through Vertex, so I assume fast mode is off the table for us. Right?**

Not since November 10, 2026. Claude Code 2.1.322 added fast mode on Vertex in three regions: global, us and eu. The release named only those three, so check which region your setup uses. It also came with a fallback: if Vertex refuses fast mode, Claude Code falls back to standard speed. A session that runs at standard speed on Vertex in one of those regions may therefore be one where Vertex declined fast mode. Run `claude --version` to confirm that you have 2.1.322 or later.